When Claude calls a tool with an argument that fails validation, such as a malformed URL, a short text explanation is often all the error needs. A `@beta_tool` function in the Anthropic Python SDK provides that by raising `ToolError` with a string.

```py
from anthropic import beta_tool
from anthropic.lib.tools import ToolError

@beta_tool
def take_screenshot(url: str) -> str:
    """Take a screenshot of a URL."""
    if not is_valid_url(url):
        raise ToolError(f"Invalid URL: {url}")
    result = capture(url)
    return result.data
```

`is_valid_url` and `capture` are helpers supplied by the developer. No content block list is required for this case, and the SDK does not log the error because it is intentional.